Displaying "Read the contracts" in place of an opaque ID takes a lookup in Claude Managed Agents (beta). A phase event of a workflow run, the execution of a program the agent wrote, identifies its phase like this:

```json
{
  "type": "workflow_run.phase_started",
  "id": "sevt_01def...",
  "workflow_run_id": "wrun_01J8XkN5uT3vHpLqRfWdY2",
  "workflow_run_phase_id": "wrph_01Kd3a1f3",
  "processed_at": "2026-10-09T14:01:46Z"
}
```

The value in `workflow_run_phase_id` matches an `id` listed at the start of the run, though the API makes no guarantee of a match, so handle a miss. The list to search is `phases` on the run's first event, `workflow_run.created`.